# How to Send the Protocol Version on an MCP HTTP Request (SEP-2575)

These steps follow SEP-2575, the Model Context Protocol (MCP) proposal created on 2025-06-18 that replaces the initialization handshake with per-request metadata. The proposal is Final and kept as a historical record, so check the current MCP specification before shipping.

**1. Choose a version.** A client may simply use its preferred version. It MAY instead call the `server/discover` RPC before any other request to find out which versions the server supports.

**2. Put the version in `_meta`.** The request payload's `_meta` field MUST carry the version. The proposal adds a required string field to the TypeScript `RequestMetaObject` interface, next to the optional `progressToken`:

```ts
export interface RequestMetaObject extends MetaObject {
  progressToken?: ProgressToken;
  "io.modelcontextprotocol/protocolVersion": string;
}
```

The proposal also adds other per-request fields (clientInfo, clientCapabilities, logLevel) that this excerpt leaves out.

**3. Set the HTTP header.** Over HTTP, the version MUST also be sent as a header, and that header is mandatory:

```http
MCP-Protocol-Version: 2025-06-18
```

It tells the server which version of the MCP specification the client is using for this specific request. Servers should reject requests where the version is missing or unsupported.

**4. Keep the two values identical.** With the header above, the `_meta` fragment reads:

```json
"_meta": {
  "io.modelcontextprotocol/protocolVersion": "2025-06-18"
}
```

A server that sees one version in the header and another in `_meta` MUST respond with `400 Bad Request`, a rule that points to SEP-2243.

**5. Repeat on every request.** No handshake stores the version for later, so each request carries it again.